**Gemini MCP: A Digital-Asset Exchange Inside Claude**

Gemini MCP is a plugin that brings the Gemini digital-asset exchange into Claude. It appears in the Claude plugin marketplace on claude.com under the short name "Gemini". Its listing calls it a secure read-only plugin that connects AI assistants to three things: live crypto markets, prediction markets and the user's own trading accounts.

The first of these is the exchange's public market data. One connection gives Claude real-time access to live prices, tickers, order books, candles and trade history. An order book is the list of outstanding buy and sell orders for a market, and a candle summarizes price movement over a period of time. The coverage extends across both spot and derivatives.

Prediction markets come second. Through the plugin, Claude can reach the Gemini exchange's prediction-market events and the tradable contracts that belong to them. Two tools are named for this area, `gemini_list_prediction_events` and `gemini_get_prediction_event`.

The third area is personal rather than public. For account-level insight, Gemini MCP adds access to the user's own trading data on Gemini, including balances, positions, open and historical orders, account summaries and trades. That access is read-only. According to the listing, the server never stores the user's credentials and never moves funds, so the account side of the plugin lets Claude look at a user's holdings without transferring them.